**My TypeScript app checks for `block.name === "Task"` to log when Claude hands work to a subagent. Isn't that the tool's name?**

That was the older name. Older Claude Agent SDK versions emitted `"Task"` in `tool_use` blocks, as did Claude Code before v2.1.63. Current versions emit `"Agent"`. A subagent is a separate agent instance that the main agent spawns for a subtask, and Claude starts it through this tool. Match both names so detection works across versions. In the TypeScript SDK, loop over the content blocks of every message that `query()` streams:

```typescript
// inside: for await (const message of query({ ... }))
const msg = message as any;
for (const block of msg.message?.content ?? []) {
  if (block.type === "tool_use" && (block.name === "Task" || block.name === "Agent")) {
    console.log(`Subagent invoked: ${block.input.subagent_type}`);
  }
}
```

The `system:init` tools list still shows the tool as `"Task"`.